**Isolate workers from anything valuable**

A container or VM with nothing worth protecting is the right home for workers of a self-hosted Claude Managed Agents server. Among the things to leave off such machines is the server API key, the credential that clients use to call the server. The reason is the agent's shell: it is unrestricted, it runs as you, and it reaches whatever you can reach. The admin command `cma-server-admin bootstrap` says so in its output.